How automatic model routing changes spending differs from one Claude Enterprise organization to another. The reason is the billing rule: every routed chat is charged at the standard rate of the model selected for it, whether Claude Haiku 5.5, Claude Sonnet 5.5, or Claude Opus 5.5. This rule governs Auto, the model router that Anthropic announced in beta on December 14, 2026, for eligible organizations.